**Q: Our policies are a bit clunky. If I run the claude-for-legal policy-redraft skill on a gap, I assume it rewrites the section and tidies the wording while it's in there?**

A: It is written to avoid that. Anthropic's `/regulatory-legal:policy-redraft` skill calls for the smallest possible edit in its redline, the marked-up version showing deletions and insertions. The order of preference is to strike a word before a sentence, a sentence before a paragraph, and a paragraph before a section. Claude is told to touch only the sections affected by the gap, meaning the mismatch between the rule and the policy, and not to restyle the whole policy. Clunky wording unrelated to the gap stays as it is.